"Every Monday at 7:30 in the morning" is what a coworking space wants for its agent's room-usage summary, but the developer keeps forgetting whether the hour or the minute comes first.

A scheduled deployment in Claude Managed Agents (beta) starts agent sessions on a schedule whose `expression` is standard POSIX cron. It has five fields in this order: `minute hour day-of-month month day-of-week`. The minute leads, and the minute level is also the finest granularity supported. For the coworking space, the `schedule` argument in Python is:

```python
schedule={
    "type": "cron",
    "expression": "30 7 * * 1",
    "timezone": "America/Los_Angeles",
}
```

Instead of trusting memory, the developer can generate and validate cron expressions in the Claude Console. After creation, `schedule.upcoming_runs_at` in the response lists the next fire times as a confirmation that the schedule was set correctly.